**`ttlMs` and `refreshBefore` (MCP Events extension)**

`ttlMs` and `refreshBefore` negotiate a webhook subscription's lifetime in SEP-3415, the Model Context Protocol Events extension (created 2026-10-05, Final). `ttlMs` is the client's optional suggestion in milliseconds. `refreshBefore`, always present in the response, is the authoritative grant: an ISO 8601 expiry timestamp, or `null` for no expiry. It SHOULD not exceed the suggestion, although a server MAY raise an impractically short one to its minimum TTL. Unless granted no expiry, the client MUST call `events/subscribe` again with the same subscription key before that time, and each refresh brings a new grant.